Copywriting deserves as much intentionality and minimalism as spacing and color do, because words in an interface are design content rather than decoration. Their only job is to make the design easier to understand and use. That is the position taken by the frontend-design skill, Anthropic's visual design guidance for Claude in the Frontend Design plugin of the claude-plugins-official repository.